**If I tell the TRES rollup skill to look at Q1 2025, will the rules it creates only apply to that quarter?**

No. In the tres-rollup-rules skill of the TRES Finance plugin for Claude Code, a period you name is the analysis window. It only narrows the discovery queries so that Claude examines recent, representative activity, and it is not the date range of the resulting rollup rule. "Q1 2025" is translated into a start of `2025-01-01T00:00:00Z` and an end of `2025-03-31T23:59:59Z` for those queries, while "last 3 months" is computed from today. The window is also optional. Give no period and the skill analyzes all history, which it describes as fine and common.